**Units for the memory sync interval across SDKs**

*Porting a self-hosted Claude Managed Agents worker from Python to TypeScript. I can copy `memory_sync_interval=10` over as `10`, right?*

The name and the unit both change. This `EnvironmentWorker` option (beta) sets the shortest time between two memory syncs while a session runs. Ten seconds is written as follows:

| SDK | Option | Value |
| --- | --- | --- |
| Python | `memory_sync_interval` | `10` |
| TypeScript | `memorySyncIntervalMs` | `10_000` |
| Go | `MemorySyncInterval` | `10 * time.Second` |

The default is 15 seconds and the minimum is 5 seconds. Shortening the interval narrows the window in which another session sees stale memories, and it costs more memory store requests.